# Troubleshooting the Deepgram and Claude interview question notebook

These entries cover the Claude Cookbook notebook published April 10, 2024, which transcribes audio with Deepgram and then asks Claude for interview questions through the Anthropic Python SDK.

**The Deepgram transcription cell fails.** For existing Deepgram users, the most common fixes are updating the `deepgram-sdk` installation and checking how many credits remain in the Deepgram account.

**`transcript.json` is not there yet.** A small delay between the end of the transcription cell and the appearance of the file is normal. Wait a few moments before running the Claude step, since it opens this file.

**You cannot find the spoken words in the JSON.** The notebook's `get_transcript(transcription_file)` function parses the file and returns the value at this path, which uses the first channel and the first alternative:

```python
with open(transcription_file) as file:
    data = json.load(file)
    result = data["results"]["channels"][0]["alternatives"][0]["transcript"]
```

**You are unsure which Claude API key is in use.** The notebook builds its client as `client = anthropic.Anthropic(api_key=...)` with placeholder text that you must replace with your own key. The environment variable is a default: `os.environ.get("ANTHROPIC_API_KEY")` applies when no `api_key` is passed. To rely on it, set the variable and drop the argument:

```python
client = anthropic.Anthropic()
```

The Deepgram key is separate and goes in the `DG_KEY` variable.

**You have a response but want plain text.** The object returned by `client.messages.create` carries its output as blocks in `response.content`. Keep the blocks whose type is `"text"` and combine them into a single string:

```python
content = "".join(block.text for block in response.content if block.type == "text")
```